The Rippit plugin on the Claude marketplace, a data platform for bulk AI analysis, gives Claude a group of tools for worksheets. Covering worksheets themselves, their templates, enrichment, export and formulas, the group includes these ten:

```
create_worksheet
create_worksheet_template
describe_worksheet_template
list_worksheets
enrich_worksheet
get_enrich_status
update_enrichment
export_worksheet
add_formula_column
read_formula_syntax
```